Kofi's connector lets field technicians send inspection reports from Claude. To pair the "where do I send it" call with the "it's sent" call, he keyed a lookup on the user's access token, and some pairings fail.

The access token can change between the two calls, so it's the wrong key. Claude's file transfers, which use the experimental MCP extension `io.modelcontextprotocol/files`, provide `requestState` for this job. It's a string that the MCP server creates when it returns an upload request on the first call. Claude sends it back unchanged on the second call, and the server uses it to match that call to the request it issued.

Kofi ties `requestState` to the tool name, the arguments, each upload target, and the signed-in user's ID. It also records that an upload request was issued. The access token is left out. Breaking changes to the extension are expected.